An application that never opted in to thinking gets it anyway once its Messages API requests name `claude-sonnet-5-6`. This affects code arriving from four older models: Claude Haiku 4.5, Claude Sonnet 4, Claude Sonnet 4.5 and Claude Sonnet 4.6. For each of them it ranks as the biggest difference of the migration. The reason is that thinking is always on in Claude Sonnet 5.6, in the adaptive form, where the model determines when and how much to think.